**The `q` parameter of `claude://code/new`**

In the deep link `claude://code/new`, which opens Claude Code in Claude Desktop on macOS, Windows, and Linux, `q` holds the text to prefill in the composer. The parameter is optional, and `prompt` is accepted as an alias for it, so these two links are equivalent:

```
claude://code/new?q=Fix%20the%20failing%20test
claude://code/new?prompt=Fix%20the%20failing%20test
```

Like every value in a `claude://` link, the text must be URL-encoded. Prompt text passed in `q` is truncated to roughly 14,000 characters.